Transcripts from Claude Managed Agents sessions stay in place until you delete them, since sessions are stateful resources. Keep that in mind when checking zero data retention (ZDR) coverage. Only self-hosted Managed Agents under Legacy ZDR are excepted; otherwise ZDR eligibility does not extend to agent memory, the beta feature built on memory stores that persist across sessions.